A developer tool drafts commit messages with `claude-opus-5-6` and pastes the reply straight into the editor. It needs one line beginning with `fix:` or `feat:` and no "Here is your message" lead-in. This model rejects a prefill (an `assistant` message placed last in `messages`) with a 400 error.

For a format that isn't schema-bound JSON, or for skipping a preamble, the Claude Messages API alternative is the system prompt. End `messages` with a `user` message, and use the `system` field to describe the format or request a direct answer. A prefill fixes the opening, but an instruction doesn't guarantee it, so the Python code verifies the text:

```python
message = anthropic.Anthropic().messages.create(
    model="claude-opus-5-6",
    max_tokens=1024,
    system="Reply with one line that starts with fix: or feat: and nothing else.",
    messages=[{"role": "user", "content": "Change: handle empty cart at checkout"}],
)
text = next(
    (block.text.strip() for block in message.content if block.type == "text"), ""
)
if not text.startswith(("fix:", "feat:")):
    raise ValueError(f"Unexpected reply: {text}")
```